# When a cache-breaking change is made matters: a Claude Sonnet 5 study

Prompt caching on the Claude API lets a request read an unchanged prompt prefix from the cache instead of writing it again. Some edits invalidate what was cached, so the next request pays to re-write it. Compaction, which replaces a long conversation with a summary once the prompt passes a token trigger, gives a long session a natural boundary at which to make such edits.

Anthropic measured this with a long issue-triage agent on Claude Sonnet 5, using the 5-minute cache and an 80,000-token compaction trigger. Apart from a control arm that changed nothing, every arm began at low effort and made two edits: a switch to the default effort and one added tool. Only the timing differed.

| Timing of the two changes | Cost per session | Cache reads as share of prompt tokens |
| --- | --- | --- |
| No changes (default effort throughout) | $0.81 USD | 91% |
| Mid-session, at requests 12 and 17 | $0.95 USD | 85% |
| On the request that triggered compaction | $0.92 USD | 86% |
| On the first request after compaction | $0.75 USD | 91% |

Mid-session, the effort switch rewrote 39,000 cached tokens and the new tool rewrote 60,000, for $0.23 USD of re-writes per session. Compared with waiting until just after the first compaction, that timing cost $0.20 USD more per session, with a 95% confidence interval of $0.11 USD to $0.29 USD.

Quality did not follow cost. The no-change, mid-session and after-compaction arms each averaged 14.2 correct labels out of 20.

The after-compaction arm finished below the control because of its early low-effort requests and because two control sessions compacted a second time. Caching does not explain that gap: the two arms' re-write costs were within $0.01 USD.